A wrapper library that covers the full life of a container template in Claude Managed Agents (beta) needs six functions. Making a template is `POST /v1/environments`, and enumerating them is `GET /v1/environments`. Reading one uses `GET`, changing one uses `POST`, and removing one uses `DELETE`, all three on `/v1/environments/{id}`. Freezing one permanently as read-only is `POST /v1/environments/{id}/archive`. These are the create, list, get, update, delete and archive operations of the environments API.